**Guessing at workers by the clock**

A music-licensing site in PHP has an agent check song credits, often with two jobs going in one session. To show how many helpers each job has active, the developer assigns each helper to whichever job started most recently. The counts are often wrong.

Claude Managed Agents (beta) supplies the link directly. A workflow run executes a program the agent wrote, and each of its agents works in its own session thread. A run's threads are the ones whose `session.thread_created` event had that run's `workflow_run_id` (`workflowRunID` in PHP).

Save that pairing when the thread is created. Status events from the run's threads arrive on the session's event stream, and each names its thread in `session_thread_id`: `sessionThreadID` in PHP, `sessionThreadId` in Java, `SessionThreadID` in C# and Go. Look the thread up in the saved pairs to credit the right run.